**Do I repeat the Notion URL in the `tools` list?**

I'm adapting the Field monitor template for Claude Managed Agents, and I figured the tool entry for Notion needs the server address again.

**Answer:** The template doesn't repeat it. The tool entry refers to the server by name, and the URL appears only under `mcp_servers`, the list where external tool servers are declared. In the `agent.md` frontmatter, `tools` has two entries:

```yaml
mcp_servers:
  - name: notion
    type: url
    url: https://mcp.notion.com/mcp
tools:
  - type: agent_toolset_20260401
  - type: mcp_toolset
    mcp_server_name: notion
```

The first entry is `type: agent_toolset_20260401`, with no other keys. The second is `type: mcp_toolset`, and its `mcp_server_name: notion` matches the `name` of the declared server. Keep those two values the same when you edit the file.